**Q: As I understand it, the Anthropic Ruby SDK runs my model class's output schema through its conforming step twice. Do I have to account for that second pass?**

That understanding is out of date. Version 2.21.0 of anthropic-sdk-ruby (2026-12-14) began conforming a model class's output schema once. A schema that the second pass used to change again is now sent after a single pass.

Only some schemas were affected. The second pass changed a schema only when it had a structural keyword written by hand, such as `all_of:` or `type:` in a field's options, or a field type of your own. If your class has either and you pass it as `output_config[:format]` or the deprecated `output_format`, inspect `Model.to_json_schema`, because from 2.21.0 that result is exactly what is sent.